Analysis of Covariance (ANCOVA), Mixed Model for Repeated Measures (MMRM), Intent-to-Treat (ITT), Per-Protocol (PP), Hazard Ratio (HR), Odds Ratio (OR), Confidence Interval (CI) and Standard Deviation (SD) are statistical terms that a trial protocol can shorten. Design terms treated the same way are Randomized Controlled Trial (RCT), Patient-Reported Outcome (PRO) and Schedule of Activities (SoA). All eleven sit in the sample list for Section 10.14 Abbreviations, which Claude writes in Step 4 of Anthropic's clinical-trial-protocol skill from the anthropics/healthcare GitHub repository.